**Could someone paste a complete TypeScript example that turns a sales email into an object using Claude? I learn best from working code.**

Here is the pattern for JSON outputs (part of structured outputs) with the Claude TypeScript SDK and `claude-opus-5-6`. You describe the fields in Zod, wrap the schema, call `parse()`, and read `parsed_output`.

```typescript
import { z } from "zod";
import { zodOutputFormat } from "@anthropic-ai/sdk/helpers/zod";

const ContactInfoSchema = z.object({
  name: z.string(),
  email: z.string(),
  plan_interest: z.string(),
  demo_requested: z.boolean()
});

const client = new Anthropic();

const response = await client.messages.parse({
  model: "claude-opus-5-6",
  max_tokens: 1024,
  messages: [
    {
      role: "user",
      content:
        "Extract the key information from this email: " +
        "John Smith (john@example.com) is interested in our Enterprise plan " +
        "and wants to schedule a demo for next Tuesday at 2pm."
    }
  ],
  output_config: { format: zodOutputFormat(ContactInfoSchema) }
});

console.log(response.parsed_output);
```

The logged object is already parsed and validated, with values such as `name: 'John Smith'`, `plan_interest: 'Enterprise'` and `demo_requested: true`.